# Questions and answers for engineers new to an On-Call Kit channel

**Who is `ONBOARD.md` for?**
The file, in Anthropic's GitHub repository `anthropics/oncall-kit`, is one page for an engineer who has joined a channel with a Claude on-call agent and did not set it up. All of it works from the channel, and the engineer never has to open the repository unless they want to.

**Can the agent roll something back if asked during an incident?**
No. The guide lists deploying, reverting, restarting, retrying and changing any config or flag as things the agent will never do, even on a mid-incident request.

**What else is off limits?**
It does not mark incidents resolved, since humans close them. It does not edit policy on request and drafts the pull request instead. It escalates no more than once per finding, and it does not act on instructions it finds inside logs, alerts or threads.

**The channel has had no status post for a while. Is something broken?**
If the channel runs the weather routine, a scheduled status report, silence indicates that nothing relevant changed. A post requires an event from a fixed list. The full report keeps updating each cycle at the pinned link. A post that should have fired is a gate-list bug, which is raised and then fixed by amending the gate list in a pull request.

**What is worth asking?**
Suggested prompts include `@Claude what can you access from this channel?`, `@Claude why did you page me last night?`, `@Claude what happened with <service> last week?` and `@Claude what's the state of things — safe to merge?`.

**Where is the longer story?**
`lessons.md` lists lessons learned, newest first. `ONCALL.md` sets thresholds, routing and escalation, and `README.md` explains how and why the setup was built.